Jonas builds control software for lab equipment. His tests talk to a simulator and a database that run only on his workstation, and he juggles four terminal windows to have Claude Code work on several fixes at once. He regularly loses track of which window is doing what.

Agent view in Claude Code fits this. It lets him run and track several sessions on his own machine, and it is meant for work that needs tools or services only that machine can reach.

A Claude project, in public beta on Pro, Max, Ultra, Team, and Enterprise plans, also runs work in parallel, but each of its threads is a cloud session unless he lets Claude run it on his computer. Because all four fixes depend on the local simulator and database, Jonas runs them as sessions on the workstation and follows them in agent view.